**A session that can't reply or even shrink itself**

A data journalist has a long Claude Code session full of research. Every message now fails with ``Invalid `encrypted_index` in `text` block``, and running `/compact` fails the same way.

The history holds hosted web-search content that the Claude API can't decrypt. This message is one of three web search wordings, along with ``Invalid `encrypted_content` in `search_result` block`` and `Failed to decrypt web search result content`. For all three, current Claude Code leaves the search calls, results and citations out of what it sends and retries the request once, so the session continues without showing the error.

Her symptoms match an older install. Before v2.1.282, Claude Code kept the refused blocks, so every later turn and `/compact` failed. On v2.1.281 or earlier, she runs this command and then resumes the session:

```bash
claude update
```